**How to test your retry path for cut-off JSON from Claude Opus 5**

When an app uses structured outputs, the Claude API feature that makes a reply follow a JSON schema, Claude can still stop before the JSON is complete. The API raises no error in that case. Only `stop_reason`, the response value that explains why Claude stopped, reveals the problem, so the app must read it every time. The code that does so can be tested by forcing a cutoff.

Start from a handler like this one, written with the Anthropic Python SDK. `TICKET_SCHEMA` is the app's JSON schema, and `send_worker` and `send_to_manager` are the app's own functions.

```python
import json
import anthropic

client = anthropic.Anthropic()


def ask_claude(message, max_tokens):
    return client.messages.create(
        model="claude-opus-5",
        max_tokens=max_tokens,
        messages=[{
            "role": "user",
            "content": f"Write a repair ticket for this message: {message}",
        }],
        output_config={
            "format": {"type": "json_schema", "schema": TICKET_SCHEMA}
        },
    )


def handle_message(message):
    response = ask_claude(message, max_tokens=4000)
    if response.stop_reason == "max_tokens":
        response = ask_claude(message, max_tokens=16000)

    if response.stop_reason == "end_turn":
        text = next(b.text for b in response.content if b.type == "text")
        send_worker(json.loads(text))
    else:
        send_to_manager(message)
```

The prompt leaves the fields unnamed because the schema supplies them.

1. Change the first call in `handle_message` from `max_tokens=4000` to `max_tokens=20`.
2. Send a tenant message. The first reply should get cut off.
3. Confirm that the second call, with `max_tokens=16000`, runs.
4. Restore the first call to `max_tokens=4000`.

This exercise covers truncation only. The handler above ignores API errors such as a rate limit error, and those need their own handling so that no message disappears.